**When Claude posts in another channel for me, will people know who asked for it?**

They will. Every message that Claude Tag posts outside the Slack conversation where it was asked carries an attribution line underneath, naming where it came from. The wording depends on where the request started.

From a thread, the line links back to that thread and names whoever last addressed Claude there, who may not be the original requester: "Sent by Claude in #team-eng on behalf of @jordan".

From a DM, the line names the person who approved the post: "Sent by Claude, approved by @jordan".